Saving between a third and a half of the cost per task in exchange for 1 to 3 points of score is the tradeoff Anthropic measured with Claude Fable 5 across WideSearch, DeepWideSearch, BrowseComp and GDPval. The lever that produced it was the effort level, which a developer chooses for each request on Claude Platform, set to `low`.